**Q: Do Claude Sonnet 5.5 thinking blocks break if I trim tools or edit old messages? My tests are inconsistent.**

They can. The preserved-thinking history-editing check applies to Claude Sonnet 5.5. A request fails it when the system prompt, tool list or an earlier message has changed since a thinking block was produced. With `prefix_mismatch_behavior` unset, a failing request might or might not get the 400 (``Invalid `signature` in `thinking` block``), so a passing test doesn't show that the edit is safe.

That setting lives at `thinking.block_binding.prefix_mismatch_behavior`, under beta `thinking-binding-controls-2026-08-01`, and `"drop_block"` drops the failing blocks. Claude Sonnet 5.5 accepts `block_binding` only with thinking on. Combining it with `thinking: {type: "between_tools"}` returns a 400.